**A nightly job asks Claude 30 separate questions about one PDF report, each with citations. Is there a way to reference the report by ID?**

Yes. Upload the report once through the Files API, keep the `id` that the upload returns, and pass it as `file_id` in the `source` of a `document` block in every Messages API request. In Python the block looks like this:

```python
{
    "type": "document",
    "source": {"type": "file", "file_id": file_id},
    "title": "Document Title",
    "citations": {"enabled": True},
}
```

The same shape works for plain text documents. Files that are already plain text, such as .csv and .md, can be uploaded with an explicit `text/plain` content type. Claude can't cite images, so a scanned PDF with no extractable text cannot be cited however it is supplied.